**OTLP endpoint** is a field on the Enterprise Admin Console's **Telemetry & updates** page that names the organization's OpenTelemetry collector. When it is filled in, Claude Code terminals signed in to the organization also send OpenTelemetry data to that collector. The data includes whatever is selected under **Content capture**, such as prompts and responses. If the computer's managed settings name a different collector, that collector stops getting the data. Claude Code doesn't ask developers first, so the admin should tell them.